An `apiKey` at initialization, followed by a call to `fetchUI()`, is the two-step launch that the Zoom plugin for Claude lists for one Zoom Contact Center channel on Android. Those steps include no `login()` call, whereas Chat and ZVA channels start with one. In the plugin's Android SDK lifecycle guide, the channel launched this way is scheduled callback.

```
fetchUI()
```